The Workload Identity Federation (WIF) management endpoints in Anthropic's Admin API create and manage three resource types: service accounts, federation issuers and federation rules. All of them live under the base URL `https://api.anthropic.com/v1/organizations/`. Each request to the federation and service-account endpoints must carry two things: the API version header and the access token. That token is an OAuth bearer token with the `org:admin` scope, which Anthropic grants only to users and service accounts that have the admin role.